**Coding assistant and fraud check compared**

A coding assistant is promptable: people ask for anything and get the code Claude writes. A fraud check is non-promptable: people make a purchase and see "approved" or "declined," which limits both the instructions and the output. The labels affect who can be served when you offer Enterprise Frontier Safeguards (EFS) on Claude Platform. The coding assistant could serve only eligible end customers (your own customers) with EFS, whereas the fraud check could serve others too.